`value` is the only body parameter of Add Project Tag Value, the Claude Admin API endpoint that adds an entry to a project tag key's list. It is a string with a minimum length of 1 character and a maximum of 256.

```json
{"value": "x"}
```

Within one tag key each value is unique, and matching is exact, letter case included. The endpoint is part of the project tags beta for eligible Claude Enterprise organizations.